**Q: Session `status` is `pending` and the messages call 404s. Bug in my code, or expected?**

That's expected. In the Claude Compliance API, a remote session (one that runs in the cloud) has no transcript while its `status` is `pending`, so the messages endpoint answers 404 `Remote session not found.` until the session starts.

```text
GET /v1/compliance/apps/sessions/remote/{session_id}/messages   (404 while pending)
GET /v1/compliance/apps/sessions/remote                         (check status here)
```

Leave the ID in your queue, look up its `status` on the list endpoint, and repeat the read once it has left `pending`. Checking the status matters because the same message also covers sessions that were deleted, never existed, or belong to an organization your key cannot read.